**Can I treat `$message->content` as the string Claude wrote? That's what the property name suggests in PHP.**

No. In the Anthropic PHP SDK, `$message->content` holds content blocks, the pieces that make up a Claude response, so you iterate over it. The words are in the `text` property of the blocks that are text blocks, and you identify those with an `instanceof` test against `Anthropic\Messages\TextBlock`:

```php
use Anthropic\Messages\TextBlock;

foreach ($message->content as $block) {
    if ($block instanceof TextBlock) {
        echo $block->text . PHP_EOL;
    }
}
```

Here `$message` is the value returned by `$client->messages->create(...)`. Put the `use` line at the top of the file with your other imports so that the short name `TextBlock` refers to the SDK's class.